Dmitri built a gateway that accepts Anthropic-format requests from Claude Code and forwards them to Amazon Bedrock. His testers see a `400` reading `Extra inputs are not permitted`, and he can't tell which input is extra.

A likely cause is context management. Claude Code pairs a context management beta header with the `context_management` body field, and breaking that pair produces this error. It is common in exactly Dmitri's setup, where Anthropic-format requests are passed on to Amazon Bedrock.

He has two fixes. He can forward both the header and the field, or he can have Claude Code run with experimental betas disabled:

```bash
export CLAUDE_CODE_DISABLE_EXPERIMENTAL_BETAS=1
```

The Claude Code version affects what each tester sees. On v2.1.304 or later, Claude Code retries on its own without the header and field, so testers on older versions are the ones most likely to report the error.